**Decision Guide: Full Onboarding or a Single TRES Skill?**

The TRES Finance plugin for Claude Code, found in the anthropics/claude-plugins-community GitHub repository, covers blockchain accounting workflows, ledger management and transaction analysis. Among its skills (sets of instructions that Claude follows for a task) is tres-onboarding, which takes a new entity, customer or account through the whole onboarding pipeline into TRES Finance. This guide shows when that skill is meant to trigger and when another skill should handle the request.

**Did the user explicitly ask to onboard a new entity, customer or account?** If so, tres-onboarding applies. Requests such as "onboard a new entity", "set up a new account in TRES", "run the full onboarding flow" and "I need to onboard [company name]" qualify. The skill is meant to trigger only when the user wants the full pipeline.

**Did the user ask for one task, with no mention of onboarding?** Then tres-onboarding should not trigger, because individual tasks have dedicated skills:

| Request on its own | Skill to use |
|---|---|
| "add wallets" | `tres-wallets-upload` |
| "validate balances" | `tres-asset-balance-validation` |
| "run a commit" | `tres-data-collection-commit` |

**Is the request ambiguous?** Confirming intent is the first of three things that tres-onboarding tells Claude to do before the pipeline starts. For unclear cases the skill supplies this question: "Are you looking to run the full onboarding flow for a new entity, or do you just need help with a specific step (like uploading wallets or validating balances)?"

Once full onboarding is confirmed, the other two preparations follow: Claude is to collect context from the user and then show the eight-step roadmap as plain text so that the user knows what to expect.